A reader of a sweep chart needs to decode both which line belongs to which model and thinking state, and what each marker size means. Two legends cover this in the plots described by the eval-audit-and-sweep skill from Anthropic's cwc-workshops repository. Grey markers labelled by effort form the small size legend, made from `plt.Line2D` handles in the skill's matplotlib example. The series legend is created first and retained on the axes:

```python
leg1 = ax.legend(loc="lower right", title="dashed = thinking on")
ax.add_artist(leg1)
```

Its title names the dashed style because the skill regards that as the one encoding that isn't obvious.